**CLI cloud sessions after their default is archived**

After you archive the Claude Code cloud environment you had saved as your CLI default, new cloud sessions launched from the terminal still start, but in the fallback environment. That remains the case until you choose a replacement, so selecting a new default is one of the updates to make before archiving. Choose it with the same command that saved the original:

```text
/remote-env
```